Sofia inherited a C# dashboard that shows how much her university department uses Claude and what it costs. It is pinned to 13.1.0 of the `Anthropic` package, and she has been asked to break the numbers down in new ways. Before extending the existing report calls, she wants to know whether they are still the current ones.

Version 13.2.0 (2026-10-23) of the Anthropic C# SDK added usage and cost reports by dimension and marked the older usage and cost reports as legacy. For new breakdowns, Sofia should upgrade to 13.2.0 or later and build on the reports by dimension instead of the legacy ones.

The same release added support for message threads, so a C# project that needs threads also has 13.2.0 as its minimum version. Version 13.2.0 was published on the same day as 13.3.0.